Conversations & SMS for GoHighLevel is a plugin from MakeBox that is listed on the Claude marketplace. It opens any GoHighLevel conversation directly in the chat. From there, a user can get a summary of the whole thread, answer by SMS, email or another channel, and leave a comment for the team. The plugin also lets the user work with saved templates, schedule messages and export the messages of a chosen period.